**Q: I'm new to this. What if the AI governance plugin's setup asks for a document I don't have handy?**

You can skip it. In the cold-start-interview skill of the ai-governance-legal plugin (Anthropic's claude-for-legal repository), a request for an upload or shared document comes with three options: paste the contents, share a file path, or say "skip for now." A skipped item is flagged as a gap in your practice profile, the configuration the interview writes, so you can fill it later. The skill also tells Claude not to rush past questions that need more than a quick tap. For a typed answer, it is to say "This one needs a typed answer — I'll wait" and hold off on the next question until you respond.